**Q: Steps to get an Apple refund for Claude for iOS? And how do I track it?**

A plan paid for on Claude for iOS is an App Store purchase, so the request goes to Apple:

1. Go to reportaproblem.apple.com and sign in with the Apple Account that bought the subscription.
2. Tap or click "I'd like to" and pick "Request a refund."
3. Choose your reason and click "Next."
4. Select the Claude subscription and click "Submit."

Apple reviews the request, decides at its discretion, and notifies you of the outcome. To see the status in the meantime, return to reportaproblem.apple.com at any time. The request doesn't cancel the subscription, so cancel separately to avoid future charges.